A first-time workshop attendee is told to press two buttons so her Cardputer-Adv can take new firmware, but she cannot find them, and her first try just restarts the device. In the m5-onboard skill from Anthropic's cwc-makers plugin, `onboard.py:_wait_for_download_port` prompts for this download-mode sequence during the FLASH stage. On the Cardputer-Adv, BtnG0 and BtnRST are small, flush-mounted buttons on the back, often easiest to press with a fingernail. The steps are:

1. Press and hold BtnG0.
2. Briefly press BtnRST and release it first.
3. Keep holding BtnG0 for about 1 more second.
4. Release BtnG0; the screen should be fully dark.

If the device reboots into UIFlow instead, BtnG0 was released too early. The script's coaching retries and tells her to hold it longer.